A beekeeping logbook lets apiary owners enter with a Claude account, and its developer wants proof that the token naming the user really came from Anthropic. Sign in with Claude, which is in beta, supplies that proof as a signature. Anthropic signs every ID token, the token that a sign-in returns to the app, so the logbook's server can check that the token is real. Two signing algorithms exist: ES256 and RS256. The developer has never touched the setting, so the logbook's tokens carry ES256 signatures, and they keep doing so until someone switches the app to RS256 in the Claude Console. The `alg` value in a token's header names the algorithm that signed it. The verifying library on the logbook's server therefore has to accept ES256.